Collecting only the visible text from a Claude API stream leaves out something that each thinking block needs. The block opens with `"signature":""`, and the actual value comes afterward in a separate `signature_delta` event. To finish with blocks that still hold their signatures, build the completed message using the final-message helper that the SDK for each language provides.